Cursor and page-token pagination divide the endpoints of Anthropic's Compliance API between them. Cursors are sent as `after_id` or `before_id` and returned as `first_id` and `last_id`. They serve activities (newest first) and chats and chat messages (oldest first). Page tokens are sent as `page` and returned as `next_page`. They serve organizations, projects, project attachments, users, roles, role permissions, groups, and group members, each with an endpoint-specific order, plus local and remote sessions (newest first) and session messages (oldest first by default). Files have no pagination and are fetched one at a time by ID.